**An IP range vanished from our allowlist. Can I see which one it was and whether it was even in use?**

Usually yes, through the Compliance API. Query `GET /v1/compliance/activities` for the activity type `org_ip_restriction_deleted`. Its optional `ip_range` field gives the range that was removed from the organization's IP allowlist, in a form like "192.0.2.0/24". Its optional `ip_range_active` field gives the range's state before removal: `true` if it was active on the allowlist, `false` if it was saved but inactive. The exception is older history. Activities recorded before these fields were added have neither one, so such a record shows that a restriction was deleted without naming the range.